**`credential_host_restricted` as a domain error: trigger, status and message**

`credential_host_restricted` is the code that the Claude Tag API returns, with status `400`, when a domain entry request tries to allow a host that your organization blocks with an entry the API can't change. A domain entry is an item in a Bundle that allows or blocks hosts. A read-only entry is one such blocker, and so is an entry in a Bundle that the API can't change. The message reads:

```text
match.hosts: a network rule of the organization that this API cannot change blocks requests to a host
```

The Claude Tag API is in beta and is available to Claude Enterprise organizations only.